**Q: My HTTP wrapper retries failed calls with backoff and leaves the user logged in meanwhile. That's fine for `invalid_grant` from a Sign in with Claude refresh too, right?**

No, that error needs its own branch. Once a refresh of a user's tokens fails with `invalid_grant`, your app should treat that user as signed out. In Sign in with Claude (beta), the error can mean the user unlinked your app, clicked **Log out of all devices** on claude.ai, or that the refresh token expired or was replaced. The remedy is a new sign-in with offline access, the approval that lets your app keep its access. Where tokens are stored per device, let the user begin that sign-in, as it ends their tokens on other devices.